Wen, a finance analyst, wants to learn to work with Claude in his team's channels, but he has never used Claude in a chat and worries that he must build that experience first.

He can take the Claude Academy course "Introduction to Claude Tag" without it. Having used Claude in a chat is helpful for the course but not required. Two things do need to be in place before he starts. Claude Tag, which people use by writing to Claude in channels and threads, must be installed in his team's workspace so that it can join channels there. Wen must also have access to Claude Tag in one or more channels. Some organizations limit it to certain roles, so if tagging it returns an access message, he should ask his admin.